**`PreToolUse` and `PermissionRequest` hooks and the Claude Code watch**

A `PreToolUse` or `PermissionRequest` hook on shell commands, set in the checkout's `.claude/settings.json`, is an example of a project hook that could approve commands. Claude Code doesn't start a watch where a project sets such a hook. A watch is the ongoing work that Claude does on a pull request after `/ship` reviews the change or after you type `/steward`. The message that appears names the file and says what to change, so follow it.